The TypeScript SDK repository and the relevant documentation page are the places to confirm bindings for Claude Managed Agents in TypeScript. A binding here means a class, method, namespace or field name in `@anthropic-ai/sdk`, such as `client.beta.agents.create`. When a needed name or behavior is not already known, look it up in one of those two places instead of guessing. Neither a cURL request shape nor another language's SDK is a valid basis for inferring the TypeScript name.